How short can review-file retention safely be in an Enterprise Frontier Safeguards (EFS) bucket? Ask Anthropic for the time allowed to respond to a case and add at least 8 days, because a file expires even while its review is unfinished. Reducing the figure also acts on files already stored, and may expire older ones and strip earlier versions. Any object named `review-…` is affected, counting from its write or replacement, and then lingers that long again as a noncurrent version (3 days at most for summaries) unless every version is deleted. The setting, 2555 by default and 9999 at most, is `ReviewExpiryDays`.